A furniture retailer uses Claude to power its storefront chat, and the greeting and returns wording that shoppers read lives in the codebase. The developer wants the eval score to go up, yet the brand lead insists on owning every sentence that customers see.

In the `/claude-api hillclimb` loop, where an agent changes the app each round and reruns a fixed eval, the fitting option is per-round diff approval. The agent shows each round's diff for a yes or no before it runs, instead of applying it and letting the user review later. This option is recommended when the artifact being changed is customer-facing copy, legal, medical or regulated content, or anything the user said a human must own. The storefront wording qualifies twice. The choice is made at plan sign-off and recorded as `approve_each_round` in the state file `_state.json`.